**If I delete a chat through the compliance API, can I get it back later?**

*Asked by a developer new to the Claude API:* I'm about to wire up chat deletion. Does it only hide the conversation, like a trash folder, and do the attachments stick around?

**Answer:** No on both counts. The Claude API's Delete chat endpoint, `DELETE /v1/compliance/apps/chats/{claude_chat_id}`, removes the chat permanently, and every message and file associated with that chat is removed along with it. The operation is destructive and cannot be undone, so it should not be treated as a soft delete or an archive step. Before sending the request, confirm that the `claude_chat_id` in the path is the chat you actually mean to remove.